**Q: Our service has no Anthropic SDK in it, just plain HTTP calls to the Claude API. How do we get the fallback middleware working?**

The middleware doesn't fit that setup. Client-side fallback (beta) is SDK middleware, code that runs around each request an SDK client sends, so it has nowhere to run when you build the HTTP calls yourself. In your case, write the refusal retry in your own code and use fallback credit with it. Redeeming fallback credit is what keeps a cached conversation from being billed as a second cache write on the retry. The same advice holds for SDK users who need custom retry logic: implement the retry yourself, with fallback credit, instead of adding the middleware.